Claude in Chrome can continue a Google Drive cleanup through follow-up prompts. Once the user has confirmed which version of a duplicate to keep, it can move the redundant copies to the trash, in bulk or one at a time. It can move files that haven't been opened in over a year to an Archive folder without deleting them. It can also replace generic names such as "Document (3)" with descriptive ones based on what the files contain.